# Questions and answers: skills, Specialists, memories and code in the Claude Science move

*What comes automatically when I add a project from the standalone Claude Science app to Claude?*
The project brings its chats, instructions, project memory and saved files such as figures and PDFs, with a record of how each file was made where the app saved one.

*What do I have to opt into?*
You choose whether to bring memories about you, Specialists and custom skills, which include drafts, uploads and GitHub imports. Pro, Max and Ultra users can also bring the websites they allowed. Each Specialist arrives as its own plugin that can be turned on or off. Published skills are already in Claude, and Claude Science includes the featured connectors.

*When are skills and Specialists left behind?*
On Team and Enterprise, Specialists and custom skills stay behind if the admin blocks custom skills. In organizations with HIPAA compliance enabled, skills, Specialists and memories (project memory too) don't come over, and neither does what code printed, unless something that comes over repeats it.

*Will they work as before?*
Their instructions are preserved. A step that relied on an app-only tool, like the environment manager, may not run, and Claude can be asked for another way. Anything that was off in the app, or had restrictions that can't carry over, arrives off and can be turned on in Plugins or Customize, whichever the sidebar shows.

*Does the code I typed in a chat's Notebook come too?*
It doesn't, and neither does its output, except code in the record of how a saved file was made. With app access, open the chat's menu, choose **View notebook**, and select **.ipynb** for each chat. The zip file's notebooks leave out plots.